Does sending the schema as an untyped map mean handling the answer as an untyped map too? A Go developer writing a trade-show lead scanner assumed so and dreaded type assertions on every field.

It doesn't. With structured outputs on the Claude API, the response from a supported model such as `claude-opus-5-6` follows the raw JSON schema, and the JSON text can be decoded into a struct. The struct's `json` tags match the schema's property names. In the Claude Go SDK, the code ranges over `message.Content` from `client.Messages.New`, switches on `block.AsAny().(type)`, and unmarshals `variant.Text` in the `anthropic.TextBlock` case.

```go
type ContactInfo struct {
	Name          string `json:"name"`
	Email         string `json:"email"`
	PlanInterest  string `json:"plan_interest"`
	DemoRequested bool   `json:"demo_requested"`
}

for _, block := range message.Content {
	switch variant := block.AsAny().(type) {
	case anthropic.TextBlock:
		var contact ContactInfo
		json.Unmarshal([]byte(variant.Text), &contact)
		fmt.Printf("%#v\n", contact)
	}
}
```

The rest of the scanner then reads `contact.DemoRequested` as a `bool`.